The Parallel Search listing in the Claude marketplace offers three example prompts under "Try asking Parallel." One asks for the original study behind the claim that it takes 66 days to form a habit and what the researchers actually measured. Another compares the free plans for Notion and Asana, asks how many guests each allows and requests citations to both pricing pages. The third asks for the latest stable Python release, with its release date quoted and a link to the official announcement.